A freelance web designer gets a chat message from a friend containing only `/plugin install css-helper@studio-tools`. He types it into Claude Code and sees `Marketplace "studio-tools" not found`.

The part after `@` names a marketplace, a catalog Claude Code installs plugins from, and he hasn't added it. The install line doesn't say where that marketplace is hosted. Names starting with `claudeai-` are hosted on claude.ai, but for any other name Claude Code has no index to look it up in.

He needs to ask his friend for the marketplace's source: a GitHub `owner/repo`, a git URL, or a path. Then he adds it with `/plugin marketplace add <source>` and runs the install line again.

A marketplace someone sends you is third-party, so he should review the plugin before installing it.